# Before the first session: a checklist for self-hosted Managed Agents

Use this list when a Claude Managed Agents environment will execute its tools on machines you operate. Each item names something to confirm before a session is started.

**1. The environment exists and you have its `env_...` ID.** With the Python SDK, the beta call is:

```python
client = anthropic.Anthropic()

environment = client.beta.environments.create(
    name="self-hosted", config={"type": "self_hosted"}
)
```

If your draft config holds more than `type`, remove the rest. Pools, capacity and networking are yours to arrange outside the API.

**2. An environment key has been generated.** This step happens in the Console, on the page for that environment, after creation and before any worker starts. Check that the value has the form `sk-ant-oat01-...`.

**3. The key is exported under the right name.** The variable is `ANTHROPIC_ENVIRONMENT_KEY`.

**4. A worker is running.** The worker is your process for collecting work and executing tools. The primary path is the SDK's `EnvironmentWorker.run()`. The CLI alternative is `ant beta:worker poll`.

**5. Sessions point at the environment.** Pass `environment_id=env_...`, precisely as you would for a cloud environment. The key and the worker are the only additions that self-hosting brings to this flow.

**6. Someone has made a decision about the web tools.** Your container does not run `web_search` or `web_fetch`, because Anthropic's servers handle them under both environment types. Open the agent toolset and either disable them, narrow them with `allowed_domains` / `blocked_domains`, or knowingly leave them as they are.